`GET /v1/sessions/{id}/events/stream` delivers a Claude Managed Agents (beta) session's events in real time, but only those that occur after the stream is opened. It replays neither current state nor historical events. For that reason the stream should be open before any event is sent. If a message goes out first, whatever is emitted before the stream opens, fast status transitions included, never arrives on that stream, and the client has to list the session's events to read it.